**Why Google Drive, Gmail and Microsoft 365 files are missing from transfer counts**

Claude Enterprise analytics counts completed file transfers through connectors in both directions, but it skips file content that a connector receives or hands back within a tool call. The Google Drive, Gmail and Microsoft 365 connectors are excluded as a result. Transfers also go unreported if they happen on a day with no other activity by that user. Finished uploads from any product appear in `connector_file_upload_count`, and finished downloads into any product in `connector_file_download_count`. The Claude API's beta List User Activity endpoint (`GET /v1/organizations/analytics/users`, `read:analytics` scope) supplies both fields.